Restarting Claude Code loses the recorded edit replay, and so does a reload of the plugin, because the data lives in memory and belongs to the current session alone. This limit applies to Replay Theater, the mod in the anthropics/claude-code-playground repository that lets a user step through the diffs of the files Claude edited in the last turn.